**Q: What happens if I change the customer profile on an Anthropic external key that a workspace is already using?**

The apply fails and nothing changes. In the Anthropic Terraform provider, `user_profile_id` on `anthropic_external_key` binds the key to a user profile (one of your customers) and cannot be updated in place, so changing it replaces the resource by destroying and re-creating it.

The API, however, refuses to delete a key that a workspace, active or archived, has as its `external_key_id`. For such a key the plan still shows a replacement, the apply fails at the delete step, and both the key and the workspace stay as they are. To use another user profile, declare another `anthropic_external_key` resource.